Working in Go, the developer of a hiking-trail guide has to declare typed structures before decoding a reply. She sent two trail summaries out to be vectorized and needs to know where the numbers sit and where usage is counted.

Her request went to the embeddings endpoint of the Atlas Embedding and Reranking API, which serves Voyage AI models such as `voyage-4`. An embedding is a list of floats representing a text. The reply is JSON:

```json
{
  "object": "list",
  "data": [
    {
      "object": "embedding",
      "embedding": [-0.013131560757756233, 0.019828535616397858 /* ... */],
      "index": 0
    },
    {
      "object": "embedding",
      "embedding": [-0.0069352793507277966, 0.020878976210951805 /* ... */],
      "index": 1
    }
  ],
  "model": "voyage-4",
  "usage": {
    "total_tokens": 10
  }
}
```

Her outer structure needs `object` (the value `"list"`), `data`, `model` and `usage`, whose `total_tokens` field reports the token count. Each `data` entry needs `object`, the `embedding` floats and an `index` that counts from 0.